**Upgrading the gem every week, still on the same API version?**

*We take every minor release of the `anthropic` Ruby gem as it comes out, so I figured we always track the newest Claude API version. A teammate says we don't. Who's right?*

Your teammate is right. Each request to the Claude API uses an API version, and the Anthropic Ruby SDK sends requests with the version that was current when the gem's major version was released. Releases that keep the same major number therefore keep you on the same API version. The way to move to a newer API version is to upgrade the gem to a new major version. For example, 2.0.0 is the first release that uses `2026-10-21`.